Runway Dev is a plugin listed in the Claude marketplace on claude.com. According to its listing, it helps developers integrate video, image and audio generation into their apps through Runway's API. The models it covers come from Runway and also from other providers. The plugin itself supplies integration guidance and account-management tools, while the media is generated through the Runway API in the developer's application.